A gardening society recorded its spring lecture, and its secretary, Ruth, wants to manage the people who sign up for the replay, including the questions on the sign-up form. Her nephew is writing the code.

The Zoom Meetings API calls these people recording registrants. The partner-built Zoom plugin's Meetings reference, in Anthropic's anthropics/knowledge-work-plugins repository, lists five operations for them under Cloud Recording:

```
GET   /meetings/{meetingId}/recordings/registrants
POST  /meetings/{meetingId}/recordings/registrants
GET   /meetings/{meetingId}/recordings/registrants/questions
PATCH /meetings/{meetingId}/recordings/registrants/questions
PUT   /meetings/{meetingId}/recordings/registrants/status
```

On the base path, GET lists registrants (`meetingRecordingRegistrants`) and POST creates one (`meetingRecordingRegistrantCreate`). The `questions` path reads registration questions with GET and updates them with PATCH. PUT on the `status` path updates a registrant's status (`meetingRecordingRegistrantStatus`). Ruth's nephew uses PATCH to edit the form's questions and GET on the base path to show her who registered.